**Why signed MCP webhooks still need the receiver's consent**

An attacker can subscribe a victim's URL using a secret the attacker picked, and the victim would receive every POST. The HMAC secret supplied by the client protects a third party from being deceived by forgeries, yet does nothing against that flood. The MCP Events extension (SEP-3415, Final, created 2026-10-05) therefore forbids delivery until intent is established. Any one proof suffices: a challenge handshake, a server-configured allowlist entry, earlier out-of-band confirmation such as through the server's dashboard, or a receiver-published well-known document. The requirement is called endpoint verification.